`CLAUDE_CODE_ARTIFACT_COMMENTS_AUTOREACT` and `CLAUDE_CODE_ARTIFACT_PUBLISH_EDITS` are two Claude Code environment variables that each switch off one artifact behavior when set to `0`. The first, available in v2.1.228 or later, stops Claude from replying on its own to comments sent to it. The second, which requires v2.1.300 or later, stops Claude from applying small changes to an artifact's local file as part of publishing it.

```bash
export CLAUDE_CODE_ARTIFACT_COMMENTS_AUTOREACT=0
export CLAUDE_CODE_ARTIFACT_PUBLISH_EDITS=0
claude
```